**Section 4.3, Justification for Dose**

Section 4.3, Justification for Dose, of the NIH/FDA clinical protocol template in Anthropic's anthropics/healthcare clinical-trial-protocol skill asks the author to justify three things: the route of administration, the planned maximum dosage, and the dosing regimen, including the starting dose. The justification applies to the study intervention(s), meaning the drug, biologic or device being tested, and also to the control product(s).